Six months after onboarding a film studio, a subtitle-generation vendor notices that its status check ran only during sign-up week. The studio had applied to Anthropic directly, and its traffic has followed the same route ever since. A developer wonders whether the one-time result still counts.

Enterprise Frontier Safeguards (EFS) may be used for such a customer only while three features on their user profile stay `active`: `storage`, `cmek` and `human_review_exemption`. The check is therefore a recurring job. With the Python SDK, each run retrieves the profile and then checks the three feature statuses:

```python
client = anthropic.Anthropic()

profile = client.user_profiles.retrieve(profile_id)
```

The same call over HTTP is `GET /v1/user_profiles/{id}`. If any of the three is no longer `active`, the platform can't keep using EFS for the studio. It ends EFS by moving the customer's traffic.